Working alone on a fitness tracker, Jonas has nobody to look over his changes. He has spent a long Claude Code session building a streak counter, and asking the same conversation "is this good?" feels like having an author grade their own essay.

A subagent code reviewer is the better choice. A subagent is an agent separate from the main one in the session. It gets a fresh pair of eyes on the codebase, and it doesn't carry the bias that the main agent might have from the session.

The order matters in the Commit step of Claude Code's Explore, Plan, Code, and Commit workflow. Jonas first tests the changes himself. When he is happy with the results, he runs the subagent code reviewer on his work before he commits.